**Q: We're planning a dividend recap mid-hold, and there are deal costs at close. I believe the returns-analysis skill says both belong in the model, with costs at roughly 2–4% of EV?**

You have it right on both counts. The returns-analysis skill in Anthropic's anthropics/financial-services repository says that dividend recaps (dividend recapitalizations) or interim distributions affect IRR, the internal rate of return, significantly and should be included if they are planned. Its IRR formula likewise calls for adjusting for interim cash flows. On transaction costs, the skill warns not to forget them. It puts them at typically 2–4% of EV (enterprise value) and notes that they reduce Day 1 equity value in a private equity deal.